**Q: My API key isn't tied to any workspace. How does the Anthropic Terraform provider decide where it acts, and should I always fill in `workspace_id`?**

A: An API key that isn't scoped to a workspace acts in the workspace named by `workspace_id`, a `wrkspc_...` ID, so set it for that key. The provider stops if the credentials are for a different workspace. Don't fill it in by habit, though: for any other organization-level credential, omit `workspace_id`. The argument is required when `platform` is `aws` or `google_cloud`.

```terraform
provider "anthropic" {
  organization_id = "00000000-0000-0000-0000-000000000000"
  workspace_id    = "wrkspc_00000000000000000000000"
}
```